**Briefing: what Anthropic's legal release offers legal aid organizations**

*Background.* In "Claude for the legal industry," Anthropic said that legal services are out of reach for many people and small businesses and that the gap is widening. It said it is working with the Free Law Project, the Justice Technology Association, and other legal aid and public service organizations to make those services more affordable and available.

*Pricing.* Significantly discounted pricing is available through the Claude for Nonprofits program. It applies to qualifying legal aid clinics, public defenders, and nonprofit legal services organizations.

*Connected tools.* MCP connectors link Claude to outside systems. Through them, Claude users can reach free and low-cost tools from BoardWise, Courtroom5, Descrybe, and Free Law Project, the four public-service connectors in the release. Courtroom5 is built for civil litigants who go to court without an attorney, roughly 80% of the total, and it handles case intake that accounts for jurisdiction, calculates deadlines, and suggests next steps in all 50 states. Its CEO and co-founder, Sonja Ebron, said that most people learn of their legal rights too late to use them, and that Claude can now reach them at the moment they are scared and looking for answers.

*Plugins.* Plugins package the tasks that a legal role runs most often. Legal Clinic manages client intake, deadline tracking, case memos, and the supervisor review queue. Law Student offers Socratic drilling, case briefs, IRAC (issue, rule, application, conclusion) grading, and bar preparation with jurisdiction-specific distinctions. Legal Builder Hub finds and installs community-built legal skills, which are reusable instructions, from public registries. It runs a security review, license check, and freshness check on every install and update.